# Briefing: Access Needed for a Zoom AI Companion Integration

This briefing collects the permissions, credentials and limits stated in the AI Companion Integration guide of the partner-built Zoom plugin, kept in the repository anthropics/knowledge-work-plugins. AI Companion is Zoom's set of AI features, including meeting summaries, transcripts and conversation archives.

**Scopes.** The guide lists three as required.

| Scope | What it allows |
|---|---|
| `meeting:read:admin` | Reading meeting data, summaries included |
| `recording:read:admin` | Accessing recordings and transcripts |
| `user:read:admin` | Reading user data for archives |

**Real-time access.** Live transcript streaming uses the RTMS SDK. Two conditions come first: Zoom's approval for RTMS access, and server infrastructure for WebSocket connections. The plugin's `rtms` skill documents RTMS in full.

**RTMS credentials.** In the guide's example, the `RTMSClient` class comes from the `@zoom/rtms` package, and its constructor receives three values from the environment.

| Constructor field | Environment variable |
|---|---|
| `clientId` | `ZOOM_CLIENT_ID` |
| `clientSecret` | `ZOOM_CLIENT_SECRET` |
| `secretToken` | `ZOOM_SECRET_TOKEN` |

**Limits to plan around.** The guide records several constraints. Most features of the AI Companion panel cannot be reached through the API. Some endpoints work only with an admin role. A summary or transcript is not ready the instant a meeting finishes, because processing takes time. Real-time access depends on the Zoom approval already described.